In 96 of 96 shipping traces, the coupling map for the single-agent-loop-kit support-desk example showed the orders subagent running right before the shipping subagent. Shipping also depends on orders for data, since the tracking id it needs is one that orders returns. On those grounds the audit dated 2026-10-08 concluded with high confidence that the pair should merge, and its plan, PLAN.md, records the verdicts `merge:shipping` for orders and `merge:orders` for shipping.